The easygerber component is one of two parts of the EasyGerber plugin in the Claude marketplace. According to its description, it lets Claude "Create, inspect, revise, export, or explicitly delete EasyGerber circuit boards, or submit user-requested EasyGerber feedback". It does this through EasyGerber's remote MCP (Model Context Protocol) tools. The uses named in the listing include EasyGerber board work and bug reports.